Two developers on a landscaping company's quoting agent disagree about a config change. One has written a permitted-address list with a single new entry for the soil-data server and assumes the built-in private ranges still apply on top of it.

That assumption is wrong for the proxy in MCP tunnels on Claude Platform, a research preview feature. With nothing set, the proxy dials upstream MCP servers in `10.0.0.0/8`, `172.16.0.0/12` and `192.168.0.0/16`. Setting `upstream.allowed_ips` replaces that RFC1918 default; it does not extend it. The pricing server on a `172.16` address and the calendar server on a `192.168` address would fall off the list.

Each private range that another upstream uses has to be written out next to the new entry:

```yaml
upstream:
  allowed_ips:
    - 172.16.0.0/12
    - 192.168.0.0/16
    - 100.64.3.0/24
```